**The `agent.message` event**

`agent.message` is the event type that carries the agent's reply in results from List Events, the Claude Managed Agents beta endpoint for a session's events. Its shape matches that of `user.message`, the event for a user's message: an `id`, a `processed_at` timestamp, a `type`, and a `content` array of text blocks.

```json
{
  "id": "sevt_011CZkZHPq1jCdq5mbRTjiVn",
  "content": [{"text": "Let me look up order #1234 for you.", "type": "text"}],
  "processed_at": "2026-03-15T10:00:00Z",
  "type": "agent.message"
}
```